Section 10.1.9.2, "Study Records Retention," belongs to `FDA-Clinical-Protocol-Template.md`, an asset of the clinical-trial-protocol skill in Anthropic's anthropics/healthcare GitHub repository. The file is a suggested protocol format for Phase 2 and 3 trials funded by the National Institutes of Health (NIH) and run under an FDA Investigational New Drug (IND) or Investigational Device Exemption (IDE) application. Its retention instructions ask protocol authors to specify how long the investigator will keep all records pertaining to the study. The investigator should use the most conservative rule for document retention, meaning the rule with the longest period.